# Code review: reading batch results with the Claude API PHP SDK

This pull request reads the output of a Message Batch, a group of Claude API message requests submitted together. The submitted code was:

```php
$i = 0;
foreach ($client->messages->batches->results($batch->id) as $entry) {
    $stopReasons[$requestIds[$i]] = $entry->result->message->stopReason;
    $i++;
}
```

**Comment 1: the method is not there.** The PHP SDK has no `results()` on `$client->messages->batches`. Results come from `resultsStream()`, and no other method provides them.

**Comment 2: the counter assumes an order.** `$requestIds[$i]` pairs the first result with the first request, the second with the second, and so on. Nothing guarantees that sequence, since results may arrive in any order. Each entry exposes the identifier of its request as `$entry->customID`, so key the array on that and delete the counter.

**Comment 3: the outcome is never checked.** An entry's `$entry->result->type` is one of `'succeeded'`, `'errored'`, `'canceled'` or `'expired'`. This loop treats all four alike. Test for `'succeeded'` first, and read `$entry->result->message` inside that branch.

Suggested revision:

```php
$stopReasons = [];
$notSucceeded = [];

foreach ($client->messages->batches->resultsStream($batch->id) as $entry) {
    if ($entry->result->type === 'succeeded') {
        $stopReasons[$entry->customID] = $entry->result->message->stopReason;
    } else {
        $notSucceeded[$entry->customID] = $entry->result->type;
    }
}
```

With this version, `$stopReasons` maps request identifiers to the stop reasons of successful messages, and `$notSucceeded` records the type of every other entry.